**Q: I'm trying to work out the division of labor for an AWS AI Factory running Claude. Am I right that we'd supply the building, the electricity and the cooling, and AWS handles the standards side?**

A: Yes, that matches how Anthropic describes Claude via AWS AI Factories, its offering for running Claude in an enterprise's own data center. The customer's contribution is physical: data center space, power, and cooling. AWS builds and operates the dedicated deployment in that space, and it holds the deployment to the same security and operational standards as any AWS Region. So although the equipment is housed in the customer's facility, the security and operational bar it must meet is the one AWS applies to its own Regions.